**Where `always_ask` goes once async tools are enabled**

`always_ask` makes a tool's calls wait for your decision in Claude Managed Agents. With async tools on, that wait holds a single call, and the agent carries on with its other work. Attach it to the tool that actually performs the sensitive action, or verify the approval inside your own code that performs it. A separate custom tool whose job is to ask a person does not stop the rest of the agent's work. Note too that the agent can reach the same goal by another route before you have answered.